**Hi all! We're tidying up old claude.ai projects with the Compliance API, and a few have scheduled tasks. Do those stop when the project goes, or does somebody have to switch them off?**

Somebody may have to. When the Delete project endpoint removes a project in the new projects experience, it ends some of the project's scheduled tasks, while others can keep running. To get rid of a surviving task, ask the user who owns it, since that user can delete it in claude.ai.

Classic projects behave differently: Delete project does not delete their Cowork scheduled tasks at all, and no Compliance API endpoint does. There too, the task's owner can remove it in claude.ai. Delete project is available only to Claude Enterprise organizations.